**Comparison: licenses of the PDF tools listed in the research-agent demo**

The file `research-agent/.claude/skills/pdf/REFERENCE.md`, the advanced reference of the PDF skill in Anthropic's anthropics/claude-agent-sdk-demos repository, closes with license information for eight PDF libraries and tools. Grouped by license, the entries look like this:

| License as listed | Tools | Count |
|---|---|---|
| BSD License | pypdf, reportlab | 2 |
| MIT License | pdfplumber, pdf-lib | 2 |
| Apache License | qpdf, pdfjs-dist | 2 |
| Apache/BSD License | pypdfium2 | 1 |
| GPL-2 License | poppler-utils | 1 |

Three licenses each cover a pair of tools. The BSD License applies to pypdf and to reportlab. Under the MIT License the reference places pdfplumber, which it recommends for structured data and tables, together with pdf-lib, a JavaScript library for creating and modifying PDF documents. The Apache License covers qpdf, a command-line tool, along with pdfjs-dist.

Two entries stand alone. The only one with a combined label is pypdfium2, the Python binding for PDFium (Chromium's PDF library), which is marked Apache/BSD License. The other is poppler-utils, listed under the GPL-2 License. No other tool among the eight carries a GPL license, so the remaining seven all appear under BSD, MIT, Apache or the Apache/BSD label.

Similar names do not imply matching terms in this list. Although pypdf and pypdfium2 begin alike, REFERENCE.md gives the first as BSD and the second as Apache/BSD. Likewise pdf-lib is MIT while pdfjs-dist is Apache.